Product photos hosted on a website and charts exported to disk reach the Claude API by different routes within the same wrapper. For the hosted photo, the request supplies its address as `{ type: "url", url }`. For the exported chart, the request includes the encoded bytes as `{ type: "base64", media_type, data }`. In the TypeScript SDK either object becomes the `source` of an image block, the content block written as `{ type: "image", source: {...} }`.